**No special failure format is needed for browsing**

When the browser your application drives can't complete what Claude asked, the reply uses the same error shape as an ordinary tool result. Describe what went wrong as text and flag the `tool_result` with `is_error: true`. Two details are particular to the browser use toolset, `browser_toolset_20260801`, on the Claude API: the result still repeats `toolset_name` with the value `browser`, and it leaves out `browser_state`, since a tab report on a failed call is rejected as `invalid_request_error`.